To show how the stock has traded and how it compares with peers, the earnings preview uses three charts and a table. One plots a year of prices, marking each earnings date vertically with its quarter and one-day move afterward. Another rebases returns to 100, drawing the subject thick and solid against thinner dashed competitors. A horizontal bar chart compares LTM P/E with the subject in navy. The table lists Ticker | Company | Mkt Cap | LTM P/E | NTM P/E | YTD % | 1-Yr %. S&P Global's earnings-preview-single skill numbers these Figures 5, 6, 7 and 8.